Getting better insights from both structured and unstructured data, without giving up rigorous security standards, is what enterprises are enabled to do with Claude through one large North American software company. That company is Snowflake. Anthropic documents the arrangement in a Claude Platform customer case study, "Snowflake powers enterprise data intelligence with Claude."